A research engineer starts a long workflow in the Code tab of the desktop app late in the day. She is close to her usage limit and wants to know what becomes of the run if she hits it partway through.

Claude Code 2.1.323 answers this. Workflows in the desktop app's Code tab now pause at a usage limit and continue after the limit resets. Her run will stop at that point and pick up again following the reset.

The same release made a second change to workflows, about what their agents treat as coming from the user. When an app marks a prompt as not typed, that prompt no longer reaches the workflow's agents as the user's request. The change depends on the app's marking: it covers prompts flagged as not typed.